**What a Claude plugin contains**

A plugin for Claude is an installable package. One plugin can hold four kinds of components:

- Skills, which are written instructions Claude loads when a task calls for them
- MCP connectors, which connect Claude to an external service
- Commands, which you run by name
- Agents, which Claude delegates parts of a task to